Someone who opens Claude on the web or Claude Desktop and finds features in unfamiliar places has not lost any work. Their chats, projects and artifacts carry over, and their plan and models are unchanged. What they are seeing is the redesigned layout called the new look, a beta that reaches Free, Pro, Max and Ultra accounts gradually and can be switched back to the old look.